# Troubleshooting: a Claude API workspace archive call does not return 200

**Applies to:** Archive Workspace, in the beta organization API of the Claude API.

**Symptom:** A request to archive a workspace comes back with an error status.

**Check the method and path first.** Archiving is done with POST, and the path ends in `/archive`:

```
POST /v1/organizations/workspaces/{workspace_id}/archive
```

**Do not assume that a missing `anthropic-version` or `anthropic-beta` header is at fault.** Both are optional on this endpoint. If you send them, `anthropic-version` is a string, such as `2026-10-21`, and `anthropic-beta` is an array of AnthropicBeta values.

**Look up the error code in the response body.** The endpoint's specific codes are the value of `error.details.error_code`. Two are defined for Archive Workspace:

| HTTP status | `error.details.error_code` |
|---|---|
| 403 | `sandbox_egress_restricted` |
| 409 | `storage_attached_during_archive` |

When the status is 409, see whether the code is `storage_attached_during_archive`. When the status is 403, see whether it is `sandbox_egress_restricted`. If the response body was saved to `response.json`, this command prints the code:

```bash
jq -r '.error.details.error_code' response.json
```

**Allow for other failures.** These two codes are not the complete set of possible errors. Like any method of the Claude API, Archive Workspace can also return the API's general HTTP errors. A response that matches neither row of the table should be handled as one of those, so record both the HTTP status and the body when you investigate.